**Q: Can my Claude Code mod show hint text in the prompt box that doesn't get sent? I'd also love to pull up one agent's transcript in the main view.**

Claude Code 2.1.300 (October 14, 2026) added both. For the hint, a mod's prompt decorations gained `virtualText`, which is text drawn in the prompt box that never enters the draft or the submitted prompt. The user sees it, but it doesn't become part of the message.

For transcripts, mods gained `$.ui.view`. Passing an agent ID shows that agent's transcript in the main view when you ask, and passing an empty object goes back:

```js
$.ui.view({ agentId })  // show the agent's transcript
$.ui.view({})           // go back
```